Property listings for a rental site were sent to Claude for translation as one Message Batch, a group of Messages API requests submitted together. The developer's collector script asks for the output immediately after submitting and treats every entry as a finished translation.

Both habits need changing. In the Anthropic TypeScript SDK, a batch's results can be accessed once it has been processed, which is indicated by `.processing_status === 'ended'`. At that point `client.messages.batches.results()` takes the batch's ID, and its return value is walked with `for await`. Each entry has a `result` with a `type`, and the script tests for `"succeeded"` before touching the message.

```typescript
// Run once the batch's processing_status is 'ended'
const results = await client.messages.batches.results(batch.id);
for await (const entry of results) {
  if (entry.result.type === "succeeded") {
    console.log(entry.result.message.content);
  }
}
```

`batch` is the object returned by `client.messages.batches.create()`, and the translated text sits in `entry.result.message.content`.